A legal operations manager at a hospital supplier wants to know what a finished case file looks like at the bottom, so colleagues opening an old dispute can see at a glance how it ended. The matter-close skill, part of the litigation-legal plugin in Anthropic's claude-for-legal repository, appends a fixed block to the matter's `matter.md` file when a matter closes:

```markdown
---

## Closed [YYYY-MM-DD]

[Resolution summary in one paragraph. Pointer to the final history entry for detail.]
```

The block opens with a `---` divider, then a `## Closed` heading carrying a date. Under it goes a single paragraph summarizing the resolution, plus a pointer to the final entry in `history.md`. That history entry holds the detail: resolution narrative, final cost, comparison with initial exposure, reserve accuracy and lessons.